The claude.ai admin settings page at claude.ai/admin-settings/artifacts is where Owners on Team and Enterprise plans control Claude Code artifacts for their organization. An artifact is a live, interactive web page that Claude Code publishes from a session to a URL on claude.ai. This admin control belongs to the Owner role and applies only to Team and Enterprise plans. On Pro, Max, and Ultra plans, no admin management applies to artifacts.